An advertising agency wants two folders per campaign chat: "inputs" for what the account team handed Claude in claude.ai, and "outputs" for what Claude built. Sorting by file extension fails, since PDFs and spreadsheets travel in both directions.

The Compliance API's Get chat messages endpoint already separates files by origin for Claude Enterprise organizations. On each message, `files` lists what the user attached, such as PDFs, images, spreadsheets, documents and pasted text, in the form claude.ai stored it. `generated_files` lists what the assistant created through tool use during the conversation, such as PDFs, spreadsheets or slide decks.

So `generated_files` maps to "outputs", and `files` on a user message maps to "inputs". One case needs a role check: on an assistant message, `files` can include files that Claude gave the user from a session in the cloud. Either array can be `null`.